**Combining an avatar and product photos in one QuickDesign edit**

Putting an avatar and two product views into one image takes three references, and their order sets their labels. Below, `avatar.jpg` becomes `@Image1`, `product-side.jpg` becomes `@Image2` and `product-top.jpg` becomes `@Image3`:

```bash
quickdesign image generate --model nano-banana-2 --reference-image avatar.jpg --reference-image product-side.jpg --reference-image product-top.jpg --aspect-ratio 9:16 --resolution 2K -p "..." -o ./edit.png --wait
```

The QuickDesign skill (anthropics/claude-plugins-community) prefers these labels to plain "the first image / second image" wording, which also works, to keep the pipeline consistent; Seedance R2V (reference-to-video) uses the same syntax. Up to about 5 references are well supported by Nano Banana 2 (Gemini 2.5 Flash Image) through the repeatable `--reference-image` flag.